# Reading a request trace after an Anthropic SDK upgrade

A developer upgraded the Anthropic SDK in a job that calls the Admin API, the interface for managing an organization, and captured three requests with secrets masked. The SDK made the first two; a hand-written HTTP helper made the third.

```text
1. SDK, before upgrade   x-api-key: ****
2. SDK, after upgrade    authorization: Bearer ****
3. raw HTTP helper       x-api-key: ****   GET /v1/organizations/cost_report
```

**Why the header changed between lines 1 and 2.** The job still sets `ANTHROPIC_API_KEY`, and the default client still reads it automatically. SDK and `ant` CLI releases that send API version `2026-10-21` put an API key in `authorization: Bearer`. The API accepts a key in that header or in `x-api-key`, so both lines are valid.

**What line 2 does not prove.** A bearer header is no evidence that an `org:admin` OAuth token was sent. If the job's environment holds both `ANTHROPIC_AUTH_TOKEN` and `ANTHROPIC_API_KEY`, the key takes precedence in the SDKs and the CLI. Leaving `ANTHROPIC_API_KEY` unset is what makes the client use the token.

**Why line 3 remains after the upgrade.** The Admin API is available as `client.beta.organization` in every SDK released from August 26, 2026 on, and as `ant beta:organization` in the CLI, but two reports are missing from the SDKs: `GET /v1/organizations/cost_report` and `GET /v1/organizations/usage_report/messages`. They are legacy, they are still supported, and they need raw HTTP. The helper can keep its `x-api-key` header. For usage and cost data through an SDK, the Usage and Cost Analytics API is at `client.beta.organization.analytics.usage` and `client.beta.organization.analytics.cost`.